Workload Identity Federation, or WIF, works in three stages at runtime. First, your identity provider issues the workload a JWT, a signed token describing its identity. Second, the Anthropic SDK exchanges that JWT for a short-lived Anthropic access token. Third, the SDK sends the access token with each Claude API request and reruns the exchange ahead of expiry. Application code therefore builds the client without an API key, calls the API normally, and contains no refresh logic of its own.